How does a system outside your server come to trust a particular agent? In self-hosted Claude Managed Agents, you publish public keys, and the MCP server or gateway that receives the agent's calls uses them to validate a token sent with those calls. The token is a short-lived JSON Web Token that your server signs and that names the agent, so access can be granted agent by agent. This mechanism is called agent identity.